### Nothing looks broken. Do I still need to configure thinking?

*My prototype on the Claude API works fine, but I feel guilty leaving settings untouched.*

Leave them. By default, adaptive thinking has Claude think as much as the request and the model's default effort call for. Keep that until your own tests show too much or too little thinking. Four situations justify a change:

- Reasoning runs long on requests that don't need it.
- A request that needed care gets a fast, shallow answer.
- Only some turns of a conversation are hard.
- The model you call answers without thinking unless you ask.

In the last case, set `thinking` to `{"type": "adaptive"}`. To change how much Claude thinks, start with the effort level and then add prompt guidance.